**`hillclimb` rounds for preserved-thinking breaks**

`hillclimb` is the `/claude-api` subcommand that drives preserved-thinking fixes once a project has an eval. Preserved thinking, on Claude models such as Claude Mythos 5.2 and Sonnet 5.5, invalidates `thinking` blocks when earlier content is edited. In this loop the metric is the drop count. A round consists of exactly one change, which is measured and then either kept or reverted according to the result.